**How do I turn down an action from my `confirm` callback or file policy and give Claude a reason?**

Raise `ToolError` (throw it in TypeScript). In the beta browser toolset of the Python and TypeScript SDKs, the message of a `ToolError` is what Claude reads as the error result, and the run keeps going afterward.

When the error comes from your URL policy, your file policy or your `confirm` callable, its text is delivered exactly as you wrote it. Keep local paths out of it for that reason:

```python
raise ToolError("That file isn't allowed for this task.")
```

This doesn't work inside `_browser_state` (`browserState` in TypeScript), where even a `ToolError` leads to `ToolsetUsageError` and stops the run.